The root script that copies secrets into files for Claude Code's self-hosted Agent Proxy, used with secret managers other than AWS Secrets Manager and Google Cloud Secret Manager, must treat fetch failures in two ways. When a failure means "try again later", as a timeout does, the script keeps the last file it wrote. When the failure is of any other kind, for example a secret that was deleted or disabled, the script removes the file so that the revoked secret stops being sent.